**Base branch no longer refreshed after a worktree is made**

After creating a worktree for a Code session, Claude Desktop used to update the user's checked-out base branch in the background. On third-party deployments, that background update ended with version 5.1231.0, released on 2026-11-10. A developer there who wants the base branch current updates it personally by running this Git command:

```
git pull
```